`GET /v1/organizations/analytics/apps/chat/projects` lists the `claude_proj_` IDs that the beta Admin API needs when setting Claude project tags on Enterprise plans.

```
GET /v1/organizations/analytics/apps/chat/projects?date=YYYY-MM-DD
```

The date must be at least one day old, and the response includes only projects that had chat activity on that date. Before calling it, the organization turns on the Analytics API and adds the `read:analytics` scope to the key.